The Intelligence settings, found within Xcode preferences, are where a developer goes to log in with a Claude account. Before that, the developer needs Xcode 26, which is downloaded from the Mac App Store. Completing the download and the login starts Claude in Xcode, which individuals on Pro or Max and premium-seat users on Team or Enterprise can use.